**Matching names that contain a square bracket in Claude Code rules**

A folder called `photos [2024` can't be targeted by typing its name as is. The pattern `photos [2024/**` matches no files, although other patterns in the same rule are unaffected. The working form is `'photos \[2024/**'`, which escapes the bracket and wraps the pattern in single quotes. Escaping is needed because glob syntax in a Claude Code rule's `paths` frontmatter field takes `[` as the start of a bracket expression like `[abc]`, and a pattern where that reading fails is invalid.